**Q: Custom proxy port range at srt Windows install time. Does my config need the same numbers?**

Yes. In the Anthropic Sandbox Runtime (srt), `windows.proxyPortRange` is the `[low, high]` port range that the JS proxies bind inside, and both ends are inclusive. It must match the range passed to `windows-install --proxy-port-range`, whose default is `[60080, 60089]`.

The reason lies in the network filters. The WFP (Windows Filtering Platform) loopback PERMIT, the filter that allows loopback traffic to the proxies, only covers the range given at install. A proxy bound outside that range would sit on a port the PERMIT does not cover. If you installed with a custom range, set `windows.proxyPortRange` to those same two numbers.